Three of five antibody-derived PD-L1 binders, and three of four marketed ones, went unrecognised by a screen built on predicted interface confidence. For that reason designs should never be ranked against antibodies on it, nor against each other by "strength". What it supports is a floor and a ceiling: scoring among the negatives means a design failed, and scoring alongside the known-binder anchors earns only a protein scientist's review. This is the recommendation of the back-tests page for Binder Gauntlet, Anthropic's skill for designing and checking de novo miniprotein binders.